**I thought letting Claude browse would rule out zero data retention. True?**

No. The browser use tool (`browser_toolset_20260801`) on Claude Platform is eligible for zero data retention (ZDR). The eligibility has a condition: restrictions apply to Covered Models, so check whether the model you use is one of them.

Browser use is a client-side tool, which means your application runs the browser and performs every action in it. Anthropic does not run browser actions. Your application returns tool results, such as page text or screenshots, in its API requests, and Anthropic does not retain page content beyond standard API handling.